**I was going to set the tree depth to 0 on the browser page reader to get only the top of the page structure. Will that work, and what happens if I leave it out entirely?**

A value of 0 is below the allowed range. In the Claude Messages API's browser toolset, the `depth` input of `read_page` is a number with a minimum of 1, so the shallowest setting is this:

```json
{ "depth": 1 }
```

`depth` sets the maximum depth of the accessibility tree that `read_page` returns. The input is optional and may be null, and its default is 15. Lowering it is one way to bring the output under the tool's 50,000-character cap.